**Planning the work for persistent agent memory**

A team adding cross-session notes to an agent on the Claude API should expect to write the storage layer itself, meaning the code that creates, reads, edits and removes files. The team does not need to design the command protocol or write the prompt that tells Claude to check its notes, since the API defines the former and injects the latter automatically. That split, protocol and prompt from the API and file backend from the developer, describes the memory tool, `memory_20250818`.